On-call notes for a hobby electronics help desk need one line per kind of failed online lookup, so that whoever is paged can tell a badly formed search from a fault on the service side.

The Claude Messages API's web search tool names the cause in `error_code`, found in the `content` object of a `web_search_tool_result` block. The HTTP status stays 200. Three codes point at the search request itself:

- `invalid_tool_input`: a search query parameter is invalid.
- `query_too_long`: the query is over the maximum length.
- `request_too_large`: the search request is too big, typically because of a long domain filter list.

For the third, the first place to look is the length of the tool's `allowed_domains` or `blocked_domains` list, the settings that restrict which sites supply results. A fourth code, `unavailable`, belongs on its own line, because it means an internal error occurred.